**Q: I thought each customer generates a client ID for us in their Claude organization and sends it over. Is that how Claude Platform OAuth works?**

It's the other way around: the client ID comes from your side. Your product is registered with Anthropic through an OAuth app, and that app gives the product its client ID. The app is created in the Claude Console by someone with the Admin role in your own Claude organization.

If you aren't an Admin there, ask one to create it. In Linked billing, what a customer contributes is an approval of your app, given by a person with the Admin or Billing role in their organization. Claude Platform OAuth is a Beta Service, so the details can change during the beta.